**Q: Filing a network ticket for an MCP tunnel host on Claude Platform. Destinations, ports, protocols?**

For a Docker Compose host running MCP tunnels (research preview), ask for these outbound paths:

- `api.anthropic.com` on port 443, TCP.
- The tunnel edge on port 7844, over both TCP and UDP.

Write both protocols on the ticket for 7844, since the requirement covers TCP and UDP. The host also has to reach your own MCP servers, which must be running at the addresses you put under `routes` in the proxy config, `config/mcp-proxy.yaml`. If those servers sit on another network segment, include their addresses and ports in the same request.